Picture a service that saves conversations and later resumes them on an older Claude model or under a different, unlinked account. The saved thinking blocks will not work in either case if they came from the current Opus or the current Sonnet. Earlier models don't receive them, and only the producing account or one linked to it can use them. These limits hold for Claude Opus 5.6 and Claude Sonnet 5.6 on the Claude API.